**Q: So our on-call got paged last night because a monitor reported zero Claude tokens for a few minutes in a row. Traffic was totally fine. The monitor reads Anthropic's usage report. What happened?**

Your monitor most likely read time buckets (the report's fixed intervals) whose usage hadn't arrived yet. In the legacy Usage and Cost API, available to Claude Console organizations, usage typically appears within about 30 minutes after the API request completes, and delays can run longer.

A bucket from `/v1/organizations/usage_report/messages` that ended in roughly the last 30 minutes can come back empty or only partly filled, even though it is closed. Base the alert on older buckets and re-query recent ones later. Since 30 minutes is typical and not a ceiling, leave extra margin.